**Finding out which tool Claude is about to call**

A hook script that inspects a tool call before Claude Code processes it needs the tool's identity and its parameters. Claude Code delivers both to hooks on the `PreToolUse` event: the tool is named in `tool_name`, and its parameters are in `tool_input`. The input also includes `tool_use_id` and the common input fields. Because the shape of `tool_input` varies by tool, a script that handles several tools should read `tool_name` first and then look for that tool's fields, such as `command` for `Bash` or `file_path` for `Read`.